`data` and `next_page` are the two top-level fields of a successful (HTTP 200) response from List Effective Spend Limits, the Claude API endpoint `GET /v1/organizations/spend_limits/effective` for Claude Enterprise organizations only (not Claude Console). `data` is an array of spend summary rows, one per member and period for which the member resolves a limit. `next_page` is a string or null: an opaque cursor that is passed back in the `page` query parameter.